**Questions about public references and plots in scArches mapping**

These answers follow the scArches guide in the scvi-tools skill of Anthropic's bio-research plugin. scArches maps new "query" cells onto a pre-trained reference model.

*Does every CellxGene dataset come with a model?*
The guide's claim is "many", so availability has to be confirmed in each dataset's documentation at cellxgene.cziscience.com. Where a model exists, the sequence is to download the reference dataset and model, load it with `scvi.model.SCANVI.load`, and map the query.

*How is a model fetched from HuggingFace?*
`hf_hub_download`, imported from `huggingface_hub`, is called with `filename="model.pt"`, a `local_dir` such as `"./downloaded_model/"`, and a `repo_id`. The value shown, `"scvi-tools/model-name"`, is a stand-in for a real repository name. The returned `model_dir` is passed to `scvi.model.SCANVI.load`.

*Under which key does the guide's `map_query_to_reference` pipeline save the embedding?*
That depends on the model type. The same key drives the neighbor graph, after which a UMAP is computed:

```python
rep_key = "X_scANVI" if model_type == "scanvi" else "X_scVI"
adata_query.obsm[rep_key] = query_model.get_latent_representation()
sc.pp.neighbors(adata_query, use_rep=rep_key)
sc.tl.umap(adata_query)
```

*Does that UMAP include the reference cells?*
It is computed on the query alone. For a joint view, the guide puts each model's `get_latent_representation()` into `obsm["X_scVI"]`, sets `obs["source"]` to "reference" or "query", merges with `sc.concat`, and runs `sc.pp.neighbors` with `use_rep="X_scVI"` followed by `sc.tl.umap`. Three panels sit side by side:

```python
fig, axes = plt.subplots(1, 3, figsize=(15, 4))
sc.pl.umap(adata_combined, color="source", ax=axes[0], show=False, title="Source")
sc.pl.umap(adata_combined, color="cell_type", ax=axes[1], show=False, title="Cell Type")
sc.pl.umap(adata_combined, color="batch", ax=axes[2], show=False, title="Batch")
```